mcp.makebox.ai is the address that the Makebox connector connects to, and that connector comes packaged with five skills for Etsy sellers. One skill finds keyword ideas (find-keywords), one weighs a list of them (compare-keywords), one manages a saved list (keep-keyword-list), one examines leading listings (learn-from-top-listings) and one studies a niche (niche-report). All six pieces make up what the Claude marketplace lists as included in Keyword Research for Etsy.